**Q: Does the provider's Auto mode review mean an extra API call through our gateway for every action Claude takes?**

No. In a Claude Desktop gateway deployment, the session asks for the model provider's review inside its normal request, and the provider sends its verdicts (its decisions on each action) back with the response. An action that gets a verdict triggers no separate request. That normal request does describe the session so the provider can judge it, including details like folder paths and a user name. The separate requests come from Claude Code's built-in safety check, which sends its own until it ends on February 16, 2027.